**Why does my Zoom App crash on startup when I open it in a normal browser tab?**

The Zoom Apps SDK works only inside the Zoom client. The zoom-apps-sdk skill in the partner-built Zoom plugin (in the anthropics/knowledge-work-plugins repository) warns that `zoomSdk.config()`, the call that initializes the SDK and requests capabilities, throws when it runs outside Zoom. An ordinary browser tab is outside Zoom, so an unguarded call fails there.

The skill's advice is to always wrap the call in try/catch and provide a browser fallback:

```javascript
try { await zoomSdk.config({...}); } catch { showBrowserPreview(); }
```

Inside Zoom, the SDK configures as usual. Anywhere else, the catch block runs `showBrowserPreview()` as the fallback.